PDF support widened twice after its debut in the Claude API. It started on November 1, 2024, for use with the new Claude Sonnet 3.5. On November 13, 2024, it extended to all Claude Sonnet 3.5 models, and on December 17, 2024, it became available without a beta header. Anthropic described it as processing PDFs to analyze both text and visual content within documents.